Ultrareview (`/code-review ultra`), Claude Code's research preview cloud code review, typically finishes in 5 to 15 minutes. It runs as a background task, which leaves the session free for continued work or other commands. One case calls for care: if you chose to have the findings posted to the pull request, leave the session open until the review is done. Claude Code posts nothing when the session ends before the review finishes.